**Q: I'm new to Managed Agents and copying examples from Claude Code's `claude-api` skill. Why do they have the web tools switched off?**

That is how the examples have been written since Claude Code 2.1.290. The release changed the `claude-api` skill's Managed Agents examples in two ways. First, they turn off the web tools unless the agent needs them. Second, they use the `auto` permission policy.

An example for an agent that has no need of the web therefore shows those tools off, while one whose agent needs them keeps them on. The changelog describes this as a change to the skill's examples.